`ProxiesTypes` and `Transport` count as renamed or removed exports in version 1.x of the `anthropic` Python SDK when the import comes from `anthropic` itself. This 0.x-era line is the pattern to flag:

```python
from anthropic import ProxiesTypes, Transport
```

`BetaBase64PDFBlockParam` and `READ_MAX_BYTES` are on the same renamed / removed list, so an upgrade from 0.x searches for all four names.